Objects are being written and then deleted under `verify/` in a bucket owned by a fitness-coaching app. The developer wants to know who creates them and why that same identity may describe the encryption key.

This bucket backs customer-owned storage on Amazon S3, part of Enterprise Frontier Safeguards (EFS, in beta) on Claude Platform. The objects are test objects, handled by the IAM role ending in `verify`. That role writes, reads and deletes test objects and their versions under `verify/`, and it lists object versions there. It also reads the bucket's configuration, can list `inventory/`, and can read the inventory report manifests under it.

Its permissions on the bucket's KMS key are `kms:GenerateDataKey`, `kms:Decrypt` and `kms:DescribeKey`. Among the seven roles that give Anthropic access, only `verify` has `kms:DescribeKey`, so that extra grant is expected on this role alone.